Up to 10 files at a time can be made searchable in a Claude conversation, each ending with its own Download button. The steps are short: attach a PDF, ask Claude to make it searchable, and follow the progress in a panel shown in the conversation until the buttons appear. This workflow belongs to GetSearchablePDF, the connector in the Claude marketplace that turns scanned PDFs into searchable ones.